A thread about falling trial conversions has been running since morning. At noon the admin turns on Amplitude access for the channel, and Wen, a growth designer, expects Claude to start pulling funnel numbers into that same discussion.

Claude Tag treats new and existing threads differently here. New threads pick up the Amplitude connector on their own. In a thread that already exists, someone has to ask Claude to use Amplitude by name.

Wen has two choices. She can stay in the morning's thread and mention the service directly, for example by asking `@Claude` to use Amplitude for the trial funnel numbers. Or she can open a new thread in the channel and ask her question there. Both depend on the connector being on in that channel.